**`decision` and `reason` in `UserPromptSubmit` output**

`decision` set to `"block"` makes a Claude Code `UserPromptSubmit` hook reject the prompt; leaving `decision` out lets the prompt proceed. `reason` is displayed to the user when the prompt is blocked and isn't added to Claude's context. The exception is a hook blocking Code Mode output before v2.1.328, where the reason is added. A hook can also block by exiting 2, and its stderr text then serves as `reason`.

```json
{
  "decision": "block",
  "reason": "Explanation for decision"
}
```